`dataOpt` and `duration` are audio parameters accepted by `client.setAudioParams` in the `@zoom/rtms` SDK. The partner-built Zoom plugin's RTMS SDK Quickstart gives `dataOpt` as 1 for a mixed stream or 2 for multi-streams, meaning one stream per participant. It defines `duration` as the chunk size in milliseconds, which must be a multiple of 20 and no more than 1000.

```javascript
client.setAudioParams({
  contentType: 2,
  codec: 4,
  sampleRate: 3,
  channel: 2,
  dataOpt: 2,        // AUDIO_MULTI_STREAMS (per-participant)
  duration: 20,      // 20ms chunks
  frameSize: 960
});
```